`cobrowse-sdk/` is the documentation directory of the zoom-cobrowse-sdk skill in the partner-built Zoom plugin in anthropics/knowledge-work-plugins. `SKILL.md` is its entry point and `get-started.md` is the setup guide. Four folders hold the rest. `concepts/` covers the two roles pattern, session lifecycle, JWT authentication and distribution methods. `examples/` contains working examples. `references/` has API, settings, event and error references along with crawled official Zoom docs. `troubleshooting/` deals with common issues, error codes, CORS and CSP, and browser compatibility.

```
cobrowse-sdk/
├── SKILL.md
├── get-started.md
├── concepts/
├── examples/
├── references/
└── troubleshooting/
```